# Code review: tightening Claude Code permissions

A teammate proposed these Bash tool permission rules and a launch command for Claude Code. `AgentName` is a placeholder for the agent that the team wants switched off.

```text
Bash(npm *)
Bash(* install)
Bash(git * main)
```

```bash
claude --disallowedTools "Task(AgentName)"
```

**On the wildcards.** All three patterns are valid. Claude Code 2.1.0 (January 7, 2026) added wildcard matching for Bash permissions with `*` at any position in a rule, and these lines place it at the end, the start and the middle.

**On the launch command.** The `Task(AgentName)` syntax for disabling a specific agent also came in 2.1.0. It worked in two places: the `--disallowedTools` CLI flag, as written here, and the permissions in settings.json. Putting it in settings.json would spare everyone from typing the flag. If the goal is to narrow the built-in tools themselves, look at `--tools`, which gained interactive mode support in that release.

**Before merging.** Run `/doctor`. Version 2.1.3 (January 9, 2026) added detection of unreachable permission rules, meaning rules that can never take effect. Warnings appeared in `/doctor` and after saving rules, and they named the source of each rule along with actionable fix guidance.

**For VSCode users.** In 2.1.3 the VSCode extension gained a clickable destination selector on permission requests. It let a person choose where the setting was saved: this project, all projects, shared with team, or session only. Check that selector before approving a request, so the rule lands in the intended scope.